Instacart is a plugin in the Claude marketplace, where its page carries an "Add to Claude" option for adding it to Claude. The listing sums up the plugin in a single line: "Groceries and more delivered as fast as 30 minutes." That delivery time is the listing's own wording, and it is phrased as a fastest case ("as fast as"), not as a fixed time for every order.